For OpenTelemetry observability of Claude Code sessions, the Claude plugin marketplace on claude.com lists a plugin built for that purpose. It gives a developer a record of session activity in OpenTelemetry form, which is often shortened to OTel. The plugin is called Dash0, and the marketplace names Dash0 as its maker.